# Code review: Claude Code settings for a Linux workstation

The author reported that Claude Code stopped a background development server during a long idle period, and proposed these two changes.

```bash
export CLAUDE_CODE_DISABLE_BACKGROUND_TASKS=1
```

In `settings.json`:

```json
{
  "respondToBashCommands": false
}
```

**Comment 1: this variable does something else.** Setting `CLAUDE_CODE_DISABLE_BACKGROUND_TASKS` to `1` turns background commands off. It also removes the `Ctrl+B` shortcut and other background features, such as running skills in the background. Starting Claude Code in bare mode has the same effect.

**Comment 2: timeouts would change too.** Claude Code can move a command to the background when it reaches its timeout unfinished. With background commands off, the command stops at the timeout instead. The Bash timeout environment variables control how long that timeout is.

**Comment 3: check for a memory-pressure stop.** On macOS and Linux, Claude Code stops running background tasks when the operating system reports critical memory pressure, as long as the session has been idle for at least 30 minutes with no turn or subagent running. The debug log states why tasks were stopped or left running. If it confirms this cause, use this line instead:

```bash
export CLAUDE_CODE_DISABLE_BG_SHELL_PRESSURE_REAP=1
```

**Comment 4: confirm that the JSON change is intended.** Shell mode runs input prefixed with `!` directly, and Claude answers the output automatically once it reaches the transcript, at the cost of a normal prompt. With `respondToBashCommands` set to `false`, the output of `! npm test` still enters the context, but Claude gives no response to it, so the author would need a follow-up prompt to have failures explained.